An evaluation meeting is coming up, and a program officer for a youth mentoring scheme wants to know where her program's logic might be thin. She isn't sure how to phrase the request to get something she can probe.

Claude can draw a theory of change, the causal chain from inputs to impact, inline in chat. This prompt asks for it:

```
I run a youth mentoring program. We pair high schoolers with adult mentors for weekly meetings over a year, and the goal is higher graduation rates. Show me our theory of change, and I want to be able to click the arrows between boxes to see what assumption each one is riding on. Where are the weak links?
```

The prompt states who is served, what happens and what outcome is sought, requests clickable arrows, and ends by asking about weak links. No files are uploaded.